**Four common beliefs about Claude API costs, corrected**

*"The model with the lowest per-token price is the cheapest."* The number that matters when you choose or switch Claude models is cost per completed task, not cost per token. Upgrades follow the same rule. A newer model version can push cost per task up or down, so run it on your own tasks before switching. In Anthropic's coding tests, most upgrades cost less per solved task, but those results are internal and directional, not guarantees.

*"Prompt caching means the conversation is no longer sent each turn."* An agent loop still resends the conversation. What changes is billing and speed. The cached prefix is charged at the cache-read rate, which is a tenth of the input price or less and differs by model, and it processes faster. Only the new content in each turn pays the 1.25x cache-write rate. The default cache lifetime of 5 minutes covers loops whose turns come seconds apart.

*"Message threads make caching unnecessary."* Message threads, a beta feature, do stop the resending while a thread lasts. Their benefit is a lower time to first token, not a lower bill, because the model still reads the whole conversation. Every request should keep `cache_control`.

*"Removing tokens from context always saves money."* Context editing is a token-hygiene lever, a member of the group that cuts spend without lowering quality, yet it does not always pay. Anthropic measured it on a short run, where it cost more than it saved, and on a long run, where it changed nothing.